`tool_changes` is an optional array on the `compaction` block, the summary block of the Claude API beta Messages API. Under the compact-2026-09-04 beta it holds `tool_addition` and `tool_removal` blocks. Together they take the request's `tools` to the tool set that was in effect when the summarized messages end. The block is to be sent back unchanged. A `tool_changes` value of `null` or `[]`, when sent back, means absent.

```json
{
  "tool_changes": [
    {
      "type": "tool_addition",
      "tool": {"type": "tool_reference", "name": "get_weather"}
    }
  ]
}
```